**Q: Building an internal model picker. For entries like Claude Haiku 4.5, must someone read the docs and type in the specs, or can software fetch them?**

Software can fetch them. The Models API, part of Claude Platform, lets you query limits and capabilities programmatically, and that covers Claude Haiku 4.5. Your picker can pull the information in code instead of depending on hand-entered values. To sanity-check the entry, the published specs for Claude Haiku 4.5 (`claude-haiku-4-5-20251001` on the Claude API) are a 200K-token context window and a 64K-token max output on the synchronous Messages API. You may also want the picker to note that this model is legacy and Claude Haiku 5.5 is current.